An internal writing tool at a marketing agency has a dropdown for choosing a Claude model and a switch labeled "let it reason first". The developer keeps a hand-typed table of what each model accepts, and some choices in it now return errors.

On the Claude API, that switch maps to the `thinking` field of the request, which configures the reasoning Claude does before answering. The effect of a value depends on the model. Some models leave thinking off until `thinking` is set. A model that has only the deprecated extended thinking rejects adaptive thinking with a 400 error, `adaptive thinking is not supported on this model`.

The table can be replaced by reading `capabilities.thinking.types` from the Models API. Defaults for `display` also vary by model, and many use `"omitted"`, so set `"summarized"` to get text. Requests with thinking have limits of their own as well.